**What happens when effort is left unset?**

A Claude API request that does not specify the effort parameter falls back to a default that varies by model. The value `medium` applies to Claude Haiku 5.5, Claude Sonnet 5.6, and Claude Opus 5.6, whereas `high` applies to Claude Fable 5.2. Effort steers a mode in which the model chooses its own amount of thinking. That mode is adaptive thinking, and it is always on for Claude Sonnet 5.6, Claude Opus 5.6, and Claude Fable 5.2.